The `size_bytes` and `md5` values from Get artifact metadata in the Compliance API are calculated over the UTF-8 encoding of one artifact version's text. The artifact content endpoint for Claude Enterprise wraps that text in a JSON object, together with `title` and `artifact_type`. A check should therefore parse the JSON and compare the two values with the `content` string encoded as UTF-8, not with the complete response body.